Hoping to save time, Lucia opened two terminals in the same project folder and started Claude Code in both. Now the authentication work and the rate-limit fix are tangled together in one set of files.

Each parallel task in Claude Code should get its own Git worktree. A worktree is a separate checkout on its own branch, and that separation stops sessions colliding on files. Lucia runs this in the first terminal:

```
claude --worktree feature-auth
```

And this in the second:

```
claude --worktree fix-rate-limit
```

Each command starts a parallel session, a full Claude Code instance working its own task. The project has to be a Git repository, since the isolation comes from worktrees. Tasks that share files still belong in a single session, one after another.